Arjun's nightly job uploads an add-on for a travel company and logs an HTTP 503. His first guess is that the upload was lost entirely, and he wants to confirm that before he touches the job.

When the response has `error_code: "registration_pending"`, the guess is wrong. This Plugins error in the Claude API means that the Plugin version was stored but is not yet usable in claude.ai. The details have the type `RegistrationPendingErrorDetails`:

```
error_code: "registration_pending"
plugin_id: string
plugin_version_id: string
```

The two IDs identify what was stored: `plugin_id` names the Plugin and `plugin_version_id` names the version. Arjun changes the job to record both values and to log this case as stored but not yet usable in claude.ai, which describes the state more accurately than treating it as a lost upload.